**What someone with a stolen scheduled task token can send**

Suppose the bearer token for a Claude Code cloud scheduled task's API trigger leaks. Whoever has it can POST to the task's `/fire` endpoint and put their own words in the `text` field, since possession of the token is enough to send text. Those words do not land as direct instructions to the task, though. They show up marked as untrusted data, because fire text in this research preview feature is enclosed in a `<routine-fire-payload>` block before it reaches the task.